Replacing the key that signs workers' tokens is undone by restoring an older backup of self-hosted Claude Managed Agents, since the database stores that key. To keep the retired key out of service, remove it before the server starts so that a new one gets generated at startup. The row to remove is `worker_token_key` in `store_config`:

```sql
DELETE FROM store_config WHERE key = 'worker_token_key';
```

For a Kubernetes deployment, issue the statement on the restored `<database>` while logged in as `<role>`. It's called for only when the key changed after the backup.